# Federation issuers in the Claude API

An organization on the Claude API can register an external OpenID Connect (OIDC) identity provider, often abbreviated IdP, as one that it trusts. The record of that registration is a `FederationIssuer` object. The trust has a specific scope: the object names an IdP that the organization accepts for the jwt-bearer grant defined in RFC 7523.

One rule ties the record to the tokens that the provider issues. A JSON Web Token (JWT) carries an `iss` claim that names its issuer, and the federation issuer's `issuer_url` has to be identical to that claim. The match is exact, so a URL that merely resembles the `iss` value does not satisfy the requirement.

GitHub Actions makes a concrete case. Anthropic's example federation issuer has the `name` `github-actions` and this `issuer_url`:

```text
https://token.actions.githubusercontent.com
```

With that registration, the `iss` claim of a matching JWT is the string `https://token.actions.githubusercontent.com`, character for character.

To look at one registration, call the Get Federation Issuer endpoint with the issuer's ID in the path:

```text
GET /v1/organizations/federation_issuers/{federation_issuer_id}
```

The call retrieves a single issuer, the one that the ID identifies, and the body of the response is its `FederationIssuer` object. Calling it takes an OAuth access token with the `org:admin` scope, because Admin API keys are not accepted on this endpoint.